All a beekeeping app's backend needs is Claude's finished advice on whether to open the hives today; the weather lookups in between don't interest the web handler. In the Anthropic Go SDK, the beta tool runner automates the tool use loop, and its `RunToCompletion` method suits this one-shot use. It keeps going until Claude gives its final response, then returns a `*BetaMessage` and an error.

```go
message, err := runner.RunToCompletion(context.Background())
if err != nil {
    log.Fatal(err)
}

for _, block := range message.Content {
    switch block := block.AsAny().(type) {
    case anthropic.BetaTextBlock:
        fmt.Println(block.Text)
    }
}
```

`runner` comes from `client.Beta.Messages.NewToolRunner`. The message's `Content` is a `[]BetaContentBlockUnion`, not a string, so each block is first narrowed to a concrete type with a switch on `block.AsAny().(type)`. Fields such as `block.Text` are read inside the matching case.